**Calls like `Join` in the Zoom Meeting SDK on Linux hand me back an error value. What might it be, and what do the values mean?**

That value is an `SDKError`. The Linux reference in the partner-built Zoom plugin (anthropics/knowledge-work-plugins) lists eleven codes. `SDKERR_SUCCESS` means the call succeeded. `SDKERR_INVALID_PARAMETER` signals an invalid parameter, and `SDKERR_TOO_FREQUENT_CALL` means the API was called too frequently. `SDKERR_UNINITIALIZE` indicates that the SDK is not initialized, `SDKERR_UNAUTHENTICATION` that you are not authenticated, and `SDKERR_NO_PERMISSION` that you have no permission. Missing devices show up as `SDKERR_NO_AUDIODEVICE_ISFOUND` (no audio device) or `SDKERR_NO_VIDEODEVICE_ISFOUND` (no video device). The remaining three are `SDKERR_INTERNAL_ERROR` for an internal error, `SDKERR_SERVICE_FAILED` for a failed service, and `SDKERR_MEMORY_FAILED` when memory allocation failed.